A failing custom tool still owes the agent an answer. In Claude Managed Agents (beta), a C# client catches the exception, turns it into a message naming the tool and the problem, and returns that message as the call's result. Since the text goes to the agent, it should say what went wrong. The event that delivers it is `BetaManagedAgentsUserCustomToolResultEventParams`, flagged with `IsError = true`.

```csharp
catch (Exception ex)
{
    BetaManagedAgentsEventParams failure = new BetaManagedAgentsUserCustomToolResultEventParams
    {
        CustomToolUseID = call.ID,
        Content = [new BetaManagedAgentsTextBlock { Text = $"{call.Name} failed: {ex.Message}" }],
        IsError = true,
    };
    await client.Beta.Sessions.Events.Send(session.ID, new() { Events = [failure] });
}
```